A plant that has no sensor data and has connected nothing can still get a useful machine diagnosis from Anthropic's Claude for Manufacturing plugin, because its `breakdown-diagnosis` skill requires no connector. Connections add evidence. Microsoft 365 supplies historian sensor exports, photos and manuals. A connector to the plant's computerized maintenance management system (CMMS) supplies assets, maintenance history and preventive maintenance plans, and the example worked through for this is Limble, brought in by way of `custom-connector`.